**Recovering a lost Claude Tag channel ID**

Suppose your script set up a Slack channel for Claude but never stored the `slch_` ID that the response returned. You can recover it from Slack's own workspace and channel IDs. Pass them as query parameters to the channel list in the Claude Tag API (beta, Claude Enterprise plan only):

```bash
curl \
  "https://api.anthropic.com/v1/organizations/claude_tag/slack_channels?slack_workspace_id=T01ABCD2EFG&slack_channel_id=C05HJKL6MNP" \
  -H "x-api-key: $ANTHROPIC_API_KEY" \
  -H "anthropic-version: 2026-10-21" \
  -H "anthropic-beta: experimental-claude-tag-2026-10-21"
```

Read the channel and its `id` from the response's `data` field. When nothing appears there, the channel has not been set up yet. The endpoint doing this work is `GET /slack_channels`.